Dmitri maintains a desktop app for a chess club and wants one component on screen that both receives a player's camera feed and displays it. He also needs to know who frees the memory used for each picture.

In the Zoom plugin's Video SDK Linux guide, from Anthropic's knowledge-work-plugins repository, the Qt example does this with a `QtVideoWidget` class inheriting from both `QWidget` and `IZoomVideoSDKRawDataPipeDelegate`, the interface that receives raw frames. For every frame it allocates `width * height * 3` bytes, converts the YUV data to RGB, and wraps the result in a `QImage` using `QImage::Format_RGB888`. A cleanup function passed to the `QImage` deletes the buffer, and the guide's comment says the image takes ownership of it.

```cpp
unsigned char* rgbBuffer = new unsigned char[width * height * 3];
ConvertYUV420ToRGB(data->GetYBuffer(), data->GetUBuffer(), data->GetVBuffer(),
                  width, height, rgbBuffer);

QImage img(rgbBuffer, width, height, width * 3, QImage::Format_RGB888,
          [](void* ptr) { delete[] (unsigned char*)ptr; }, rgbBuffer);
```